**Smart Reports delegates** is the group that Claude Enterprise smart reports creates automatically to give delegates (members who run reports without being admins) their permission, through a custom role of the same name. Removing a delegate in **Manage access** also takes them out of this group, provided the automatic role is the only one using it. If the group is used beyond that role, the person stays a member until someone removes them by hand in **Organization settings > Groups**.